AppTweak is a plugin listed in the Claude plugin marketplace on claude.com. It lets a user ask questions and run analysis on four kinds of subject: apps, keywords, competitors and markets. The answers draw on AppTweak data. Its marketplace listing, at claude.com/marketplace/plugins/apptweak, carries an "Add to Claude" button for adding the plugin.